**What does a cache hit do to the pause before the first word?**

*Total beginner here. Our support bot sends Claude the same long product manual on every call, and users stare at a blank box before text appears. Someone mentioned prompt caching. Is that only about price?*

It affects speed as well. The blank-box wait is time to first token (TTFT), and every uncached input token adds to it on each call that sends it. With prompt caching on the Claude API, the opening part of the prompt (the prefix) can be read from cache. A cache read skips reprocessing that prefix, so TTFT drops on every call that reads it. Calls that don't read the cache don't get that gain. The size of the drop depends on how much of the prompt is cached, so time it on your own workload.